**Q: My script walks through memory history on Bedrock and expects an error when it hits a redacted version. Should I be catching a failure there?**

There is no failure to catch, because retrieving a redacted memory version succeeds. In the beta memory stores feature of the Claude API on Amazon Bedrock, a memory version is one entry in a memory's history, and a redacted one still comes back as a `BetaManagedAgentsBedrockMemoryVersion` object. Four of its fields are set to `null`:

- `content`
- `path`
- `content_size_bytes`
- `content_sha256`

Your script should therefore be ready for `null` in each of those fields, including `path`, which otherwise holds a value such as `"/preferences/formatting.md"`. To detect the redaction itself, have the script check the `redacted_at` field.